Claude Code mods, small TypeScript functions that change how Claude Code works, can be used by teams to build their own controls and functionality. Anthropic gives three examples. For CI/CD status, a mod can show the pipeline's status in a pane beside the conversation and update it as builds pass or fail. For production safeguards, a mod can require confirmation before any command touches production config. For audit logging, a mod that loads first can record every call that every other mod makes.